The live Pricing page from Anthropic is where every per-model price in Claude API cost optimization comes from; remembered rates are never used. The `/claude-api cost-optimize` workflow requires fetching it, together with the platform guide "Optimizing for cost and intelligence", before any saving is sized. The cost cookbook and the Usage and Cost Analytics API docs are different: they are fetched when the user needs full write-ups or schemas.